# Decision guide: adding a key and handling `parentSettingsBehavior`

This guide is for an administrator of Claude Desktop on third-party (3P) who has been told to add a key to Claude Code managed settings, the administrator policy for Claude Code. Three questions decide where the key goes and what to do with `parentSettingsBehavior`, the setting that affects how Claude Code's policy and Claude Desktop's policy combine.

**Did the machine have managed settings before this change?**

- *Yes.* Add the key to the existing settings and don't touch `parentSettingsBehavior`. If it has a value, keep the value, and if it is unset, leave it unset. Any change alters how the two policies combine.
- *No.* Create the settings with your key, and set `parentSettingsBehavior` to `"merge"` as well. If you skip `"merge"`, Claude Code by default ignores the managed policy values that Claude Desktop supplies, including the sandbox limits and the allowed MCP servers. A single unrelated key in the new settings is enough to cause this.

**Does the machine have a profile or a registry value?**

A Mac can hold a configuration profile for Claude Code, and a Windows device can hold the `Settings` value under `HKLM\SOFTWARE\Policies\ClaudeCode`. When either exists alongside managed settings files, Claude Code by default ignores most keys in the files. Put the key in the profile or the registry value, unless the guide that you're following rules those out.

**Do Code sessions get settings from a server or a gateway?**

Some Code sessions receive server-managed settings, and others receive `code` settings from a Claude apps gateway. For these sessions, the place where you set `parentSettingsBehavior` is different. There are two cases, each with its own instructions: the Claude API is your provider, or a Claude apps gateway sends `code` settings.